Revocation of a certificate authority (CA) leaves any Claude Enterprise MCP tunnel install that still uses that CA in a failing state that lasts until someone acts. Requests fail from the moment of revocation, and two actions end the failure. An Owner can add the revoked CA again, or you can replace the CA. Until one of those happens, the affected install keeps failing requests.